**Q: New to the Python Claude Agent SDK. I understand I need some kind of ID to roll files back to how they were before my prompt. Where does that ID come from in code?**

A: It's the UUID of the user message for your prompt, which file checkpointing uses as the restore point. Send the prompt with `client.query()` inside an `async with ClaudeSDKClient(options)` block, loop over `client.receive_response()`, and keep the first user message's UUID:

```python
options = ClaudeAgentOptions(
    enable_file_checkpointing=True,
    permission_mode="acceptEdits",
    extra_args={"replay-user-messages": None},
)
checkpoint_id = None

async with ClaudeSDKClient(options) as client:
    await client.query("Add doc comments to utils.py")
    async for message in client.receive_response():
        if isinstance(message, UserMessage) and message.uuid and not checkpoint_id:
            checkpoint_id = message.uuid
```

Import `ClaudeSDKClient`, `ClaudeAgentOptions` and `UserMessage` from `claude_agent_sdk`. The `not checkpoint_id` test stops later user messages from overwriting the first UUID. Without `replay-user-messages`, the UUIDs don't arrive in the stream.